The `cease-desist` skill in the ip-legal plugin of Anthropic's claude-for-legal repository treats unregistered copyrights with caution. It notes that US suits require registration for filed claims, and that statutory damages and fees require pre-infringement registration. An unregistered copyright therefore receives this flag during drafting: "We may not be able to file suit on an unregistered US copyright without registering first — `[SME VERIFY]` before the letter threatens litigation."